**Stopping plugins that install by running a command**

Reviewing a plugin catalog, Noor, an endpoint administrator at a publishing house, spots entries that get onto a laptop by executing a command there. She doesn't want Claude Code running installers of that kind on staff machines. These are plugins with a `command` source, and the managed setting `disableCommandPluginSources` blocks them.

With the block in force, such plugins can't install or update, and any already present stop loading in terminal sessions. The setting also blocks `headersHelper` commands. It doesn't block other source types. To limit which marketplaces (plugin catalogs) are usable at all, Noor uses the `strictKnownMarketplaces` allowlist or the `blockedMarketplaces` blocklist in managed settings.